Visa, in a testimonial about Anthropic's commerce blueprint (a repository of reference shopping and merchant agents built on Claude), said: "Merchants are telling us they want more control over how AI engages their customers." The company described its collaboration with Anthropic as helping bring together Claude's intelligence with the trust, security and global reach of the Visa network. According to Visa, this lets merchants deliver better customer experiences while maintaining the relationships that drive their businesses.